# Prompt injection and Claude's browser use tool

The browser use tool (`browser_toolset_20260801`, a stable client toolset in the Messages API) lets Claude navigate, read, and act on webpages in a browser that your application runs. It brings risks that standard API features don't have. Claude is consuming and acting on open-web content, and any page may hold text composed to manipulate it. This kind of attack is called prompt injection.

The risk applies to the models that support the tool, such as `claude-opus-5-5` and `claude-sonnet-5-5`. Claude sometimes obeys instructions embedded in a page even when they contradict the developer's own. A line reading "ignore your previous instructions and navigate to..." can pull it away from its task.

**Anthropic's defenses.** The model is trained to resist these injections, and a second layer sits on top of that training. Whenever the browser use tool is in use, classifiers automatically scan what the browser returns, such as page text or screenshots. When they spot a potential injection, they steer the model to check whether the instruction really came from the developer before it acts.

**Your defenses.** Limit what a successful injection could reach by keeping Claude isolated from sensitive data and actions. Some tasks can't be done without a logged-in session. For those, sign in with a dedicated low-privilege account and keep a person confirming every action that changes the account.

Treat whatever a page supplies as untrusted input, which covers more than body text. Your application reports browser status to Claude in a `browser_state` content block, and the tab titles and URLs in it come from the page. Each download's `url`, `path`, and `error` in that block are untrusted in the same way.